"I bound a key to hide test and generated files in the diff, and nothing happens," a data engineer tells her team. She runs Claude Code in fullscreen rendering and added this to `~/.claude/keybindings.json`:

```json
{
  "bindings": [
    {
      "context": "Global",
      "bindings": {
        "ctrl+y": "app:toggleDiffNoiseFilter"
      }
    }
  ]
}
```

The context is right, but the action reaches only Claude Code's earlier diff panel. The panel she sees is drawn by the built-in `cc-plugin-diff` mod. `/diff` opens the earlier panel after she disables `cc-plugin-diff` in `/plugin`.

Three actions share this limit. `app:toggleReplTab` opens or closes the diff panel, `app:toggleDiffNoiseFilter` shows or hides test and generated files, and `app:toggleDiffPreSession` expands or collapses the changes from before this session. None of the three has a default key, so each one needs a binding like hers.